**Troubleshooting a Legacy ZDR workspace setup in the Claude Console**

These entries cover problems that an eligible platform may meet while setting up separate workspaces to offer zero data retention (ZDR) on Covered Models to its customers.

**The Platform Zero Data Retention terms don't appear at portal.anthropic.com.**
Check with your account team before continuing. The same applies if you use Claude through a cloud platform or already signed ZDR terms outside the portal. Accepting the terms comes first in the process, followed by the required steps for each model, which are due by the dates Anthropic provides.

**The organization doesn't have Legacy ZDR, or it signed a separate ZDR addendum for its customers.**
Send nothing through a new workspace yet. Ask your Anthropic account team first.

**It isn't clear which workspace served a request.**
Look at the `anthropic-workspace-id` response header, which identifies the workspace that handled it. Before customer traffic starts, send one test Covered Model request through "Eligible customers," the workspace for customers confirmed as ZDR-eligible, and one through "All other customers," and read the header on each response.

**It isn't clear whether retention is set correctly.**
Open the Data retention page. The expected state is 30-day retention on "All other customers" and no 30-day retention on "Eligible customers."

**A request in the "Eligible customers" workspace returns a 404 or 400 error.**
Do not turn on 30-day retention to make the error go away. That workspace is the one that should be without 30-day retention. Your Anthropic account team handles questions about the setup.